`~~chat` is the placeholder for the chat category in the finance plugin of Anthropic's knowledge-work-plugins GitHub repository. Plugin files write it wherever they mean the chat tool that the user has connected. The plugin's CONNECTORS.md names Slack as the included server for this category and lists one other option, Microsoft Teams. Slack is thus the server that comes with the plugin, while Microsoft Teams is named as an alternative.